**Q: I'm fairly new to Kubernetes. I have a Git repo with working code but no Dockerfile or chart yet. Does the Ankra plugin for Claude have anything that gets me from there to something running?**

A: The skill for this is `ankra-applications`. It takes source code from a Git repository to a running deployment on one or many Ankra clusters. Its scope includes registering the application and working with the files that are generated for it: the Dockerfile, the chart and `.ankra/pipeline.yaml`, which is used by Ankra Pipelines. The same skill applies whether the target is a single Ankra cluster or several of them.